Token totals for a wedding-planning chatbot on Claude Sonnet 5.5 come back smaller than the developer expected after she reworded an early message. The counting call returned 200, and she searches the response for a list of what was removed.

No such list exists there. With `thinking.block_binding.prefix_mismatch_behavior` set to "drop_block", the Claude API's `/v1/messages/count_tokens` endpoint runs the preserved-thinking check, which compares each replayed thinking block with the system prompt, tools and messages that preceded it. A block that fails is left out of the count, and the call succeeds.

The endpoint never returns `input_transformations`, the array in which `/v1/messages` responses report each dropped block. It can therefore tell her whether something is broken and where, through the 400 it returns in "error" mode, but not how many blocks were lost. For that number, she needs a billed `/v1/messages` replay in `drop_block` mode.